**Q: Writing error handling for a Claude Sonnet 5.5 app that trims old tool results. Do I need a branch for thinking mismatches?**

You need two branches, unless you change the design. Trimming old tool results edits history, so later `thinking` blocks fail the Claude API's preserved-thinking check. On Claude Sonnet 5.5, Claude Opus 5.5, Claude Haiku 5.5 and Claude Fable 5.1 with `prefix_mismatch_behavior` unset, such a request may return a 400 or may return no error. One result promises nothing about later requests, so handle both.

Two options remove that requirement. Keep the history append-only, meaning nothing already sent ever changes, or set `prefix_mismatch_behavior`, which opts the request in to enforcement.